A workshop instructor pays for model usage out of a small training budget. Before she has her class run an exercise on reviewing agent logs, she needs to know its cost and how much class time it takes.

For `CMA_agent_security_review.ipynb`, the Claude Managed Agents notebook in Anthropic's claude-cookbooks repository that reviews finished agent sessions for actions outside an agent's limits, the answer depends on the part. Parts 1 and 2 run offline in seconds. Part 3, the review itself, is the only part that calls a model, and it takes about ten minutes.

Anthropic estimates the cost of reading the twenty example sessions in Part 3 at $0.09 on Claude Haiku 5.5, which is the default, or $2.79 on Claude Opus 5.5. Both figures are estimates at list prices.